An Admin API key or admin token gives the program that holds it the power to manage an Anthropic organization. Its reach varies with the credential. Through the Admin API, the program may handle members, invites and workspaces. Through the Compliance API, it may read activity records, and through the Usage and Cost Analytics API it may report usage and cost. These credentials are meant for administration. A program that needs to call Claude, for instance to send a message, authenticates with a different credential.